Before Monday's board update, a finance analyst named Tomás recomputes by hand every figure that Claude gives him in Slack, because he can't tell where the numbers came from.

A quicker check is to make Claude Tag (Claude in Slack channels and DMs) expose its basis. Claude can sound certain and still be wrong, most often by covering only one source or one date range. Before he shares or acts on a result, Tomás should open the source links Claude posted and ask it to show its work, with prompts such as "which channels did you search?" or "show me the query you ran".

For numbers and facts that matter, the requirement belongs in the original request:

```
@Claude pull the quarterly renewal totals, and include the source for every figure
```

Adding "show me the query" to the ask serves the same purpose.